**`actor.email_address` and `data` in the Claude Enterprise Analytics API**

`actor.email_address` is the field that per-user usage reports and per-user cost reports return in Claude API version `2026-10-21`; it was previously named `actor.email`. `data` is the new name for what activity summaries responses called `summaries`. Both renames belong to the Claude Enterprise Analytics API, and responses under this version omit the old names entirely, so parsers must switch to the new ones.